A "token budget," in the sense used for context awareness, is the context window space that a Claude model has left. Context awareness means tracking that budget throughout a conversation and managing tasks against what remains. It exists only in Claude Sonnet 4.5 and Claude Haiku 4.5, and it pairs well with Claude Platform's memory tool for handling context transitions. Claude Sonnet 4.5 is retired on Anthropic-operated platforms, while partner-operated platforms set their own retirement schedules.